`write:compliance_review_cases` is a scope for Admin API keys on the Claude API. An Admin API key that has this scope can call the beta Respond to Review Case endpoint, `POST /v1/compliance/review/cases/{case_id}/respond`. That endpoint sends the organization's conclusion on a compliance review case, a record of messages that Anthropic flagged and sent to the organization to review, and it closes the case for good.